**From token leak to compromise**

One exposed token on a Claude Enterprise MCP tunnel does not always mean replacing the tunnel. The incident escalates if a setup token and a connect token could both have been exposed, or if two attempts at revoking the leaked token have failed. At that point the team follows the compromise response, ending in a shutdown and a replacement tunnel. Where no compromise case of any kind applies, the procedure to follow is the leaked-token response.